Two zeros in a Claude app eval's score column look identical even when one stems from a model refusal and the other from a wrong answer. Each cause needs its own handling, so the cause has to be stored alongside the attempt. The runner does this by giving each failed attempt a failure class, choosing among genuine failure, timeout, refusal, and harness-or-serving error.